Two labmates are stuck for opposite reasons. One wants to do impactful work in cell engineering and cannot begin; the other has already locked in her technique, cell types and tissue context. The "Fix One Parameter at a Time" principle in the Intuition Pumps skill, part of Anthropic's bio-research plugin, covers both cases: "Constraints engender creativity, but too many constraints prevent it." A parameter here is a choice such as the technique or the cell type. For the first labmate, the skill's self-check asks whether he has at least one concrete constraint to work with. For the second, it asks whether she has fixed more than 2 parameters before starting, and it warns that an over-constrained project fails if any assumption fails.